**Q: What's in the business profile from smb-onboard?**

The gotchas file of the smb-onboard skill, in Anthropic's Small Business plugin, shows a sample profile filled in with example data. It has nine fields: Business, Size, Top headaches, Connected tools, Country, Currency, Financial year end, Weekly cadence and Onboarded, which holds the onboarding date. The sample, which illustrates the draft Claude shows an owner for approval before saving, reads:

```
Business: Lakewood Hardware — retail hardware store
Size: 4 people (including owner)
Top headaches: cash flow gaps · slow-paying contractors · scheduling part-timers
Connected tools: QuickBooks, Gmail
Country: US
Currency: USD
Financial year end: 31 December
Weekly cadence: weekly check-in every Monday
Onboarded: 2026-04-23
```